Noor operates infrastructure for a company that is setting up storage of its own alongside Anthropic's API. She wants to manage it from Ruby, and she wants to be told when it breaks and when it comes back. Her current plan is a timer that checks every few minutes.

Anthropic Ruby SDK 2.13.0, released on 2026-11-23, added External Storage to the Admin API beta, so the management side was a beta feature in that release. It also added webhook events for external storage failure and for recovery. Noor can handle those two kinds of event in her webhook receiver in place of the timer.

The same version added an error code to Message Batches creation, which matters if her team also submits batches from Ruby. All three additions need version 2.13.0 or later.